# Converting packed color pixels to YUV420

Custom video injected through the Zoom Video SDK for Windows must be in YUV420 (I420) planar format, not RGB. The Send Raw Video example in the partner-built Zoom plugin, kept in anthropics/knowledge-work-plugins, supplies a function named `RGBToYUV420` for the conversion.

Its input has 3 bytes per pixel. Although the function name says RGB, the bytes are read in BGR order: starting from index `(y * width + x) * 3`, blue is at offset 0, green at offset 1 and red at offset 2.

The output is three separate planes. The Y plane carries brightness and has one byte per pixel, width × height bytes in all. The U and V planes carry color, and each is a quarter of the size of Y, so a whole frame occupies `ySize + uvSize * 2` bytes. The loop matches that layout: Y is written for every pixel, while U and V are computed at quarter resolution, only where x and y are both even, and stored at `(y / 2) * (width / 2) + (x / 2)`.

```cpp
int rgbIndex = (y * width + x) * 3;
int R = rgb[rgbIndex + 2];  // BGR order
int G = rgb[rgbIndex + 1];
int B = rgb[rgbIndex + 0];

int Y = ((66 * R + 129 * G + 25 * B + 128) >> 8) + 16;
yBuffer[y * width + x] = (char)Y;

if (y % 2 == 0 && x % 2 == 0) {
    int uvIndex = (y / 2) * (width / 2) + (x / 2);
    int U = ((-38 * R - 74 * G + 112 * B + 128) >> 8) + 128;
    int V = ((112 * R - 94 * G - 18 * B + 128) >> 8) + 128;
    uBuffer[uvIndex] = (char)U;
    vBuffer[uvIndex] = (char)V;
}
```

These are BT.601 formulas in integer arithmetic. A white pixel, with R, G and B all 255, comes out as Y = 235, U = 128 and V = 128.